**Using the Zoom Video SDK for Web with a front-end framework**

Developers who build custom Zoom video sessions inside a front-end framework get two examples from the partner-built Zoom plugin's video-sdk/web skill. Next.js and Vue/Nuxt projects are served by the Framework Integrations example. React projects are served by the React Hooks example, which is about the official React library for the Zoom Video SDK for Web, a package named `@zoom/videosdk-react`.